A plant controller sitting through first-time setup is about to be asked for the shop's hourly labor figure, and she wants to know where the number will end up, since a teammate may later be shown the setup page.

In Anthropic's Claude for Manufacturing plugin, commercial rates are collected in step 10 of `onboarding`, the skill that runs when a plant says "set us up". Step 10 asks for each rate in plain language. Before it asks anything, it tells her that the numbers go on the plant's private rates page in her Claude account, the page titled `Plant rates: <company>`, and never on the setup page a teammate may be shown. The statement comes first so that the person answering knows where the values go before she types them.